Remote MCP's listing in the Claude marketplace names 24 tools, and every name begins with either `get_` or `list_`. Examples of the first kind are `get_payroll_calendar`, `get_home_address` and `get_contractor_invoice`. Examples of the second are `list_bank_accounts`, `list_employee_holidays` and `list_career_feedback`. Remote MCP is the connector that links AI tools to the global employment infrastructure Remote operates.